**Q: My understanding is that the claude-for-legal M&A diligence schema splits arbitration into binding and non-binding, and also tracks insurance and audit rights. Do I have that right?**

You do. The "M&A Diligence — Standard" schema in the corporate-legal plugin's tabular-review skill has a `classify` column, one with a fixed options list, for each of the three topics:

- `dispute_resolution` asks how disputes are resolved and takes litigation, arbitration_binding, arbitration_nonbinding, mediation_first or silent.
- `insurance_requirements` asks what insurance must be maintained and takes none, general_liability, professional_liability, cyber, workers_comp or umbrella.
- `audit_rights` asks whether either party has audit rights and takes none, counterparty_may_audit_target, target_may_audit_counterparty or mutual.

The audit values show direction between the target (the company under buy-side review) and its counterparty, with mutual as the two-way value.